WG consensus is sufficient on its own for one category of work in the Model Context Protocol (MCP) Governance Working Group: docs on onboarding and mentorship culture and practice, which the group adopts autonomously. Consensus also governs raising community concerns with Core Maintainers, but in that case the group's input is advisory and does not bind the Core Maintainers.